**Is there an API call for cancelling an invite we sent to the wrong person?**

*We invited someone to our organization by mistake and they haven't joined yet. I'd like to pull the invite back from a script. Does the Claude API have anything for that?*

Yes. The Claude API has a Delete Invite endpoint, `DELETE /v1/organizations/invites/{invite_id}`, whose job is to delete a pending organization invite. You put the invite's ID in place of `{invite_id}`. Two things to keep in mind: the endpoint is described as acting on invites that are pending, which matches your situation, and it belongs to the beta organization part of the Claude API reference. On success the response's `type` is `"invite_deleted"`.